**Q: I maintain one retry helper for all our Claude models. After a dropped stream it sends the partial text back as an assistant message. Is that right everywhere?**

It's right only for Claude 4.5 models and earlier. On those models, Messages API recovery has three steps:

1. Save all content successfully received before the error.
2. Send a new request that includes the partial response as the beginning of a new assistant message.
3. Resume streaming to receive the rest.

```python
messages = [
    {"role": "user", "content": original_prompt},
    {"role": "assistant", "content": partial_text},
]
```

For Claude 4.6 and later, step 2 changes: put the partial response in a user message that tells the model to continue from where it left off. Tool use and thinking blocks can't be partially recovered. Interrupted streams with structured outputs or strict tools should be discarded and sent again.